# How to Configure Claude Fable 5 Across Platforms (Python)

An application that runs Claude Fable 5 on several platforms needs the right model ID for each one. Three distinct strings cover all seven platform options.

**Step 1: Map each platform to its ID.** The keys in this Python dictionary are the application's own labels, and the values are the exact model IDs.

```python
FABLE_5_IDS = {
    "claude_api": "claude-fable-5",
    "microsoft_foundry": "claude-fable-5",
    "claude_platform_on_aws": "claude-fable-5",
    "google_cloud_google_managed": "claude-fable-5",
    "google_cloud_anthropic_managed": "claude-fable-5",
    "amazon_bedrock": "anthropic.claude-fable-5",
    "amazon_bedrock_runtime": "global.anthropic.claude-fable-5",
}
```

Only the two Amazon Bedrock entries carry a prefix. Amazon Bedrock adds `anthropic.`, and Amazon Bedrock (bedrock-runtime) adds `global.anthropic.`. Claude Platform on AWS uses the plain ID, as do both the Google managed and Anthropic managed forms of Claude Models on Google Cloud.

**Step 2: Plan for thinking.** Claude Fable 5 runs with adaptive thinking always on. Under adaptive thinking, the model chooses how much to think, and the effort parameter steers that choice. On the Claude API, effort defaults to `high` for Claude Fable 5. Extended thinking is a different mechanism: the manual mode on earlier models, in which the developer sets `budget_tokens`. To influence how much Claude Fable 5 thinks, work with effort.

**Step 3: Keep the mapping easy to replace.** Claude Fable 5, released June 9, 2026, remains available but is classed as legacy. Claude Fable 5.2 is the current Fable model, and Anthropic suggests considering a move to it. Holding all the IDs in one dictionary means that the model names for a later migration are edited in one place.